**What chat and session tags add to Claude Enterprise cost reporting**

Chat and session tags extend tag reporting in the Usage and Cost Analytics API past claude.ai projects. They label chats, Claude Code sessions and Cowork sessions that sit outside any project, so a report can count them together with project work. An organization that bills departments or clients for its Claude usage gains the most when part of that work never enters a project. The feature is in beta, and only eligible Claude Enterprise organizations can run these reports.